**Troubleshooting the local server in Claude's MCP server quickstart**

These entries apply to `server.mjs`, the one-file JavaScript server built with the MCP TypeScript SDK in Anthropic's quickstart "Build your first MCP server for Claude". You start it with `node server.mjs`.

**The terminal shows `failed to listen on 3000`.** Another program holds the port. Stop that program and start the server again. The message comes from the `listen` callback, because Express 5 delivers a taken-port error through the callback's `err` argument rather than throwing it. The file takes its port from the `PORT` environment variable and falls back to 3000. A healthy start binds to `127.0.0.1` and prints `quickstart-server listening on http://localhost:3000/mcp`.

**A request to `/mcp` returns 405 "Method not allowed."** The request used GET or DELETE. Both are answered on purpose with this JSON-RPC body:

```json
{ "jsonrpc": "2.0", "error": { "code": -32000, "message": "Method not allowed." }, "id": null }
```

Send a POST instead. Only the POST route processes MCP: it creates a new server and transport for that request, runs `await server.connect(transport)` followed by `await transport.handleRequest(req, res, req.body)`, and closes both when the response closes.

**You suspect the project setup.** Compare what you ran with the expected sequence, and remember that every command after the first two belongs in the `mcp-quickstart` folder:

```bash
mkdir mcp-quickstart
cd mcp-quickstart
npm init -y
npm pkg set type=module
```

The third command writes a default `package.json`, and the fourth makes Node.js treat the project's files as ES modules. Also check `node --version`, which must report 18 or later.

**`claude -p` doesn't send your prompt.** Claude Code, Anthropic's command-line coding tool, must be installed and signed in. Keep the server running in one terminal window and use a second for these commands.